Running `/scaffold-commerce-agent` in Claude Code starts a three-step process from the Claude for commerce plugin. First comes an interview about your stack. Next, the command plays the plan back to you. Finally it scaffolds the agent on the reference packages of Claude for commerce, the open-source blueprint the plugin ships with. The result can be a shopping agent for customers inside your app, a merchant agent for the people running the store, or both.